The memory tool works with any other tools on Claude Platform because it is orthogonal to them, meaning it does not alter how they behave. Web search still searches and bash still runs commands just as they would without it. Its contribution is a place where Claude writes facts down and later retrieves them. Those facts would otherwise be lost when the context window resets.